**Q: First day on this task, sorry. Which Claude Console pages should I look at to see that we're ready for a Google Cloud Storage bucket with Enterprise Frontier Safeguards?**

On Claude Platform, look at two pages.

1. **Programs** (`https://platform.claude.com/settings/programs`): if your organization has access to Enterprise Frontier Safeguards, which is in beta, it appears there with a **Configure** button.
2. **Data retention** (`https://platform.claude.com/data-controls/retention`): select **Organization** at the top to find **Connect storage**, then check that you can select **Google Cloud Storage** under it.

When **Google Cloud Storage** can't be selected, hold off and contact your Anthropic account team before starting part 1 of the customer-owned storage setup, which is checking your Google Cloud organization policies.